# The Claude Opus Line, Oldest to Newest

Reading the Claude Opus models in version order shows three of the lifecycle states that Anthropic uses. The states and dates here are those on Anthropic's model deprecations page after the November 23, 2026 announcement about Claude Opus 4.5. They hold on Anthropic-operated platforms such as the Claude API, and partner-operated platforms such as Amazon Bedrock keep their own schedules.

**Retired.** The two oldest models are no longer available, and requests to them fail. `claude-opus-4-20250514` was deprecated on April 14, 2026 and retired on June 15, 2026. `claude-opus-4-1-20250805` followed, with deprecation on June 5, 2026 and retirement on August 5, 2026.

**Deprecated.** The next version, `claude-opus-4-5-20251101`, still functions but is no longer recommended. Its deprecation date is November 23, 2026, and its retirement date is January 22, 2027. Microsoft Foundry has one exception: Azure subscriptions that sent requests to the model before January 22, 2027 keep it until February 22, 2027.

**Active.** Every later Opus model is Active, which means fully supported and recommended for use. Anthropic advises moving workloads to Active models for the highest level of support and reliability.

| Model | Deprecated | Tentative retirement date |
| --- | --- | --- |
| `claude-opus-4-6` | N/A | Not sooner than February 5, 2027 |
| `claude-opus-4-7` | N/A | Not sooner than April 16, 2027 |
| `claude-opus-4-8` | N/A | Not sooner than May 28, 2027 |
| `claude-opus-5` | N/A | Not sooner than July 24, 2027 |
| `claude-opus-5-5` | N/A | Not sooner than September 22, 2027 |
| `claude-opus-5-6` | N/A | Not sooner than December 21, 2027 |

Two markings identify an Active row in Anthropic's status table. The deprecation column reads "N/A", and the retirement date begins with "Not sooner than", which makes it a tentative earliest date.